A custom-written worker can poll a self-hosted Claude Managed Agents (beta) environment and still be missing from the liveness count. That happens when it omits the `Anthropic-Worker-ID` header while polling for work, because the count ignores workers without it. Another thing to verify when the count reads zero is the worker host's configuration: a worker authenticating with an environment key needs `ANTHROPIC_ENVIRONMENT_KEY` and `ANTHROPIC_ENVIRONMENT_ID` there. The count appears as `workers_polling` in the response from `GET /v1/environments/{environment_id}/work/stats`.